**Turning off a plugin that Claude Code auto-loads from `~/.claude/skills/`**

A plugin made with `claude plugin init my-tool` loads when Claude Code sessions start. There are two ways to end that. You can delete its directory, `~/.claude/skills/my-tool/`, or you can disable it from the shell by its ID. Since no marketplace supplied the plugin, the ID uses `skills-dir` in the marketplace name's position, which marks the skills directory as its origin. The resulting command is `claude plugin disable`:

```bash
claude plugin disable my-tool@skills-dir
```